A release engineer wants every deployment marked on the team's Grafana graphs, so that a jump in errors can be matched to a release. The grafana-api skill's reference (grafana plugin, `anthropics/claude-tag-plugins`) handles this with annotations. `POST /api/annotations` creates one from `time` in milliseconds, an optional `timeEnd`, `tags`, `text`, `dashboardUID` and `panelId`. Omitting the dashboard makes a global annotation:

```json
{"time": 1700000000000, "tags": ["deploy"], "text": "Checkout release"}
```

To read the marks back, she calls `GET /api/annotations` with `from` and `to` in millisecond epoch. It also accepts `tags` (repeatable, combined with AND), `type` (`annotation` or `alert`), `dashboardUID`, `panelId` and `limit`. The `limit` defaults to 100, and the endpoint has no `page` parameter.